# Team guideline: who resizes an image, our code or the Claude API?

Our services send three kinds of images to Claude models. The rule for each follows from the model's resolution tier, which sets a maximum long edge and a maximum number of visual tokens (28×28-pixel patches). Claude 4.7 and later models, Claude Opus 5.6 included, get 2,576 px and 4,784 tokens automatically, so nobody should add a beta header or opt-in flag for it. All remaining models, such as Claude Haiku 4.5, get 1,568 px and 1,568 tokens.

**Tool screenshots: we must resize.** For the computer use and browser use toolsets, a screenshot or zoom image in `tool_result` content that breaks either limit comes back as a validation error. A 3840x2160 px capture is too large for both tiers. A 1920x1080 px capture fits Claude Opus 5.6 but exceeds the standard-tier limits.

**Dense documents and screenshots sent for reading: keep the detail.** This is work that high resolution serves. Claude Opus 5.6 processes 1920x1080 px at full size for 2,691 tokens and 2000x1500 px for 3,888. On Claude Haiku 4.5 these shrink to 1456x819 px (1,560 tokens) and 1269x952 px (1,564 tokens).

**Everyday photos: we should resize.** Left alone, a 3840x2160 px photo becomes 2576x1449 px on Claude Opus 5.6 and takes all 4,784 tokens, against 1,560 at 1456x819 px on the standard tier. That is the upper end of the gap, roughly three times as many tokens for one picture. When the task does not need fine detail, downsample before sending to hold costs down.

Resizing ahead of upload is also the preferred route for low latency, and it simplifies any workflow that deals in pixel coordinates.